**Scenario: fixing dense prose halfway through a Claude Fable 5.1 session**

Twenty turns into drafting a product guide, a user presses an app's "write more plainly" button. The complaint is plausible: Claude Fable 5.1 writes with few stock phrases and little unexplained jargon, yet its prose is sometimes denser than Claude Fable 5's, with longer sentences and fewer paragraph breaks. The developer has to decide how the button reaches the Claude API.

*Rejected: rewriting `system`.* The history holds thinking blocks, and the API's prefix check passes each one only while the system prompt, tool list and earlier messages are unchanged. A failure might or might not surface as a 400 error. Editing the earlier assistant turns is out for the same reason: they must stay exactly as the API returned them, thinking blocks included.

*Chosen: a new user message.* A user message is the preferred place for an instruction against mannered prose, and appending one edits nothing. With the Python SDK's `messages` list:

```python
messages.append(
    {"role": "user", "content": "Please remove all mannered prose."}
)
```

That short form tends to work. The fuller instruction defines the term: mannered prose puts metaphor and flourish where direct statement belongs, such as "a dial worth turning" for "a parameter worth varying," and the model should use the literal phrase when one is available. For future sessions, that text can also go in the system prompt from the start.

*Other safe routes.* To change instructions or tools in a running session, send a mid-conversation system message and leave `system` and `tools` alone. For a reminder repeated each turn, use a turn-scoped system message (`role: "system"` with `clear_at: "next_user_message"`, in beta under the header `mid-conversation-system-clear-at-2026-08-21`) instead of injecting and removing text.